**Q: Which specific 400 and 403 error codes should I expect when creating a plugin through the API?**

For Create Plugin (`POST /v1/organizations/plugins`), there are three named codes under HTTP 400 and one under HTTP 403. The 400 codes are `cmek_key_disabled`, `cmek_key_network_blocked` and `unsupported_charset`. The 403 code is `sandbox_egress_restricted`. Each one is the value of `error.details.error_code` in the response body, so that is the path to read when you need to tell the three 400s apart. The endpoint belongs to the Plugins API, which is open to Claude Enterprise organizations only, and it can also return the Claude API's general HTTP errors.